`AnthropicBeta.of(String)` creates a beta header value from any string in the Anthropic Java SDK. A beta header is what enables a particular beta feature on a Claude API request. The factory matters when the header was released after the SDK version in your project, so no named constant exists for it yet:

```java
import com.anthropic.models.beta.AnthropicBeta;

AnthropicBeta beta = AnthropicBeta.of("some-new-beta-2026-01-01");
```

Its main purpose is to cover undocumented or not yet supported values until a newer SDK release defines them.